A research associate at a brokerage has a long first report on a newly covered company sitting in a folder, and she wants a systematic way to know whether it is finished before anyone senior sees it. Anthropic's GitHub repository anthropics/financial-services has a document for that moment. The initiating-coverage skill in its equity-research vertical plugin includes a "Quality Control Checklist for Initiation Reports", stored at `plugins/vertical-plugins/equity-research/skills/initiating-coverage/assets/quality-checklist.md`. An initiation report is the report that starts a firm's coverage of a company. The checklist opens with one instruction to Claude: "Before delivering an initiation report, verify all items below are complete." Its items cover critical minimums, deliverables, report length, structure, formatting and citations. The repository's README adds that such outputs are drafts for review by a qualified professional, so her reviewer still signs off.